Halfway through planning a pop-up market in Toronto, an event organizer realizes that vendors need a number to text and call that isn't his personal phone, and he wants it today.

The AgentPhone connector covers this inside Claude. Through it, an agent, or the person working in Claude, can buy a dedicated US or Canada phone number on the fly. The same connector then sends, receives and replies to messages and places voice calls. Every one of these steps happens through tool calls, with full conversation context. The organizer could buy a Canadian number with `buy_number`, text vendors with `send_message`, and ring a vendor with `make_call`, all listed among AgentPhone's tools.